Microsoft Foundry supports extended thinking, the `budget_tokens` thinking setting of the Messages API, on different Claude models depending on who hosts the deployment. Foundry hosted on Azure offers it on Claude Haiku 4.5 alone. Foundry hosted on Anthropic offers it on Claude Haiku 4.5 and Claude Opus 4.5 as available, and on Claude Opus 4.6 and Claude Sonnet 4.6 as deprecated.